**Do agents need rewriting after a move to Amazon Bedrock or Microsoft Foundry?**

They don't, provided that the new inference provider offers the model that the agent names. A self-hosted Claude Managed Agents server does the translation itself, starting from the Claude API model ID in the definition, for example `claude-opus-5-6`. What can differ between providers is support for certain tools and agent settings, which is worth reviewing ahead of the decision. If an agent uses a model that came out after your server's version, an entry in the server's settings might be required.